**How to Plan Controllers and Listeners for a Zoom Windows Meeting SDK App**

These planning steps draw on the architecture guide in the Zoom plugin from Anthropic's knowledge-work-plugins repository. In the Zoom Windows Meeting SDK, a controller is the per-feature object returned by a getter on `IMeetingService`.

1. **Match everyday features to getters.** Audio mute/unmute maps to `GetMeetingAudioController()` and video start/stop to `GetMeetingVideoController()`. Use `GetMeetingShareController()` for screen sharing, `GetMeetingChatController()` for meeting chat, `GetMeetingParticipantsController()` for participants, `GetMeetingRecordingController()` for recording or raw data, and `GetMeetingWaitingRoomController()` for the waiting room.

2. **Separate features with similar names.** Sign language has `GetMeetingSignInterpretationController()`, distinct from `GetMeetingInterpretationController()` for language interpretation. Remote control has `GetMeetingRemoteController()`, distinct from `GetMeetingRemoteSupportController()` for remote support.

3. **Check the rest of the list.** Raw archiving is `GetMeetingRawArchivingController()`, reminders are `GetMeetingReminderController()`, and real name auth is `GetMeetingRealNameAuthController()`. The guide describes `GetMeetingAANController()` as Auto Accept Notification. Immersive view, documents, meeting indicators and production studio correspond to `GetMeetingImmersiveController()`, `GetMeetingDocsController()`, `GetMeetingIndicatorController()` and `GetMeetingProductionStudioController()`.

4. **Plan the listener classes.** A listener is a C++ class deriving from the feature's event interface, whose name takes the form `I[Feature]Event` or `I[Feature]CtrlEvent`. All pure virtual methods of the interface must be implemented. An audio listener, for instance, extends `IMeetingAudioCtrlEvent` and overrides callbacks such as this one:

```cpp
void onUserAudioStatusChange(IList<IUserAudioStatus*>* lstAudioStatusChange) override;
```